A startup building a vulnerability-triage tool for security teams sees Claude Mythos 5.2 in Anthropic's price list and adds it to the project plan, assuming that any listed model is ready to call.

Claude Mythos 5.2, Claude Mythos 5.1 and Claude Mythos 5 have limited availability. They are open only to organizations verified through Anthropic's verification programs, such as the Cyber Verification Program. A published price doesn't mean open access.

To request access, the organization applies to the program that covers its use case, so the plan needs an application step before any work that depends on a Mythos model. Budgeting can go ahead in the meantime. Claude Mythos 5.2 costs $8 per million base input tokens and $40 per million output tokens, while Claude Mythos 5.1 and Claude Mythos 5 cost $10 and $50.